**Q: I'm assuming that with Infobip Message my agent just fires off a message and never finds out what happened to it. Is that how it works?**

No, that assumption doesn't match what its Claude Marketplace listing describes. According to the listing, Infobip Message lets an AI agent send messages across SMS, RCS, MMS, and Viber through a single tool call, and it offers the possibility of getting delivery reports back. The stated purpose of those reports is that the agent knows whether the message landed. An agent that sends a Viber message or an SMS can therefore learn the delivery outcome. The listing words this as a "possibility to get delivery reports back," so it is described as an available capability.